The web search tool on the Anthropic API, introduced on May 7, 2025, is turned on by enabling it in requests to the Messages API. Once a developer has enabled it in a request, Claude can supplement its knowledge with current, real-world data. According to Anthropic, developers who build this way do not need to manage their own web search infrastructure.